**Replacing a hand-kept training spreadsheet**

Every Friday, Priya, a learning coordinator at a logistics company, messages colleagues to ask how far they got in their Claude courses and types the answers into a spreadsheet. The Claude API can supply those rows through the List Academy Enrollments endpoint, `GET /v1/organizations/academy/enrollments`. It lists the Academy Enrollments of an organization's members, and each enrollment shows one member's progress in one Claude Academy course, which matches one row of her sheet.

```bash
curl https://api.anthropic.com/v1/organizations/academy/enrollments \
    -H 'anthropic-version: 2026-10-21' \
    -H "Authorization: Bearer $ANTHROPIC_API_KEY"
```

The variable must hold an Admin API key with the `read:academy` scope. Her company must be a Claude Enterprise organization, because the endpoint is not available to Claude Platform (Claude Console) organizations or to organizations with HIPAA readiness enabled.